**`resources` for files, `agent.custom_tool_use` for handlers**

`resources` (C#, Go: `Resources`) is where local files are mounted during a migration to Claude Managed Agents (beta): upload each file the agent reads through the Files API, then mount it. `agent.custom_tool_use` is the event that custom tool handlers respond to, and they run inside your event loop. In this Python fragment, `get_weather` is your own function:

```python
if event.type == "agent.custom_tool_use":
    result = get_weather(**event.input)
    client.beta.sessions.events.send(
        session.id,
        events=[
            {
                "type": "user.custom_tool_result",
                "custom_tool_use_id": event.id,
                "content": [{"type": "text", "text": result}],
            }
        ],
    )
```